**I run a support bot on the Claude API, some chats on `claude-sonnet-5-6` and some on other models. How can I get predictable behavior when a thinking block goes invalid, and recover automatically?**

Make the failure loud, then handle it per chat. On all requests, send the beta header `anthropic-beta: thinking-binding-controls-2026-08-01` with this setting:

```json
{
  "thinking": {
    "type": "adaptive",
    "block_binding": {
      "prefix_mismatch_behavior": "error"
    }
  }
}
```

A failed prefix check, meaning content before a thinking block changed, is then a 400 error on every model: "The block is bound to a different conversation." When it arrives, log it, change the value to `"drop_block"` for that one conversation, and resend once. Use `"drop_block"` on all of that conversation's later requests and save the choice with it, since the API doesn't remember the setting between requests.